**Do I need two parsers, one for Compliance API activities fetched by timestamp range and one for those fetched with a cursor?**

A single parser is enough. Anthropic's Compliance API Activity Feed returns identical `Activity` objects under both consumption patterns: window polling, where requests are bounded by `created_at.gte` and `created_at.lt`, and cursor-driven incremental reads, where a cursor from one response is passed on the next request.

The patterns differ in the state your client persists between calls. A cursor-driven reader has to keep its saved cursor from one run to the next, whereas window polling suits stateless workers on a fixed schedule. Keep that bookkeeping in the fetch layer, and the code that maps `Activity` fields can be shared by both.